**Got `messages.3.content.0: cache_control is not permitted on a turn-scoped system message (clear_at: 'next_user_message')`. What now?**

Remove `cache_control` from the first block of `messages[3]` and put it on the last block of the preceding user turn. That message is a turn-scoped system message, a Claude Messages API beta feature (header `mid-conversation-system-clear-at-2026-08-21`) whose text stops rendering, or is cleared, once a later user message exists. A cleared message is never part of a cache key, so a breakpoint on one of its blocks could never match, and validation rejects it.

The top-level automatic caching field needs no adjustment on your side: it passes over turn-scoped messages when it chooses where the breakpoint goes.